The `/portfolio-status` skill in Anthropic's litigation-legal plugin includes an anomaly rule called high-risk uncovered, which fires on `risk in [high, critical]` and `outside_counsel.firm == null`, meaning that no outside firm is recorded for a high or critical matter. Another rule, missing fields, fires when any required field in a matter's log entry is null. The required fields are `risk`, `materiality`, `status`, `opened` and `conflicts.status`.